**Each of my users has their own login for a third-party service. How do I handle those credentials with Claude Managed Agents without resending them every time?**

Put them in vaults. A vault in Claude Managed Agents is a store of per-user credentials for third-party services. You register the credentials once, and afterwards you reference them by ID when you create a session.

Take a product whose agent works in each customer's project tracker. You register a customer's tracker credentials a single time. Whenever you create a session for that customer, you supply the ID as the reference, and you don't register the credentials again.